# Side by side: `client.messages.create()` and `client.messages.stream()` in the Anthropic TypeScript SDK

Switching a Claude API call in `@anthropic-ai/sdk` from a non-streaming request to a stream changes the supporting code around it. The table compares the points that tend to be missed.

| Concern | Non-streaming `create()` | `stream()` |
|---|---|---|
| Span of `timeout` | Claude's whole response time, plus reading the body | The wait for response headers only |
| Request ID | `_request_id` on the returned top-level object | `stream.request_id` |
| Cancelling | An `AbortSignal` in the `signal` request option | The stream's `abort()` method |
| Error after cancelling | `APIUserAbortError` | `APIUserAbortError` |

**Timing.** The first row follows from when headers are sent. A non-streaming response delivers them only on completion, so the limit includes generation. On a stream, `timeout` never ends output that has started to flow.

**Tracing.** Code that logs `message._request_id` finds nothing after the switch, since a message built from a stream has no such property. Nested objects lack it as well. The stream's own `request_id` is readable in a `text` event handler or after `await stream.finalMessage()`.

**Staying with `create()`.** A slow call can get its own limit, in milliseconds, through the second argument:

```typescript
import Anthropic from "@anthropic-ai/sdk";

const client = new Anthropic({ timeout: 60 * 1000 });

const message = await client.messages.create(
  {
    max_tokens: 1024,
    messages: [{ role: "user", content: "Hello, Claude" }],
    model: "claude-opus-5-6"
  },
  { timeout: 120 * 1000 }
);
```

Here the client replaces the 10-minute default with one minute per attempt, and this one call gets two minutes. Either setting also removes the SDK's check that refuses long non-streaming requests.